**Question:** What exact commands repoint an existing `ant` profile at another Claude Console workspace? I don't want a second profile cluttering things up.

**Answer:** It takes two commands, in this order, shown for a profile named `other-ws`:

```bash
ant profile set workspace_id wrkspc_01... --profile other-ws
ant auth login --profile other-ws
```

The first writes the new workspace ID into the profile's config. The second is required: changing the setting alone leaves the existing token scoped to the old workspace, and only a new sign-in mints a token for the new one. A side effect to expect is that a sign-in naming a profile makes it the active profile. If you normally work elsewhere, switch back with `ant profile activate default`, or whichever profile you use day to day.